**What kind of report do I get once a cold-call practice session with the Law Student plugin is over?**

Step 4 of the `cold-call-prep` skill, in the Law Student plugin of Anthropic's claude-for-legal repository, is a post-drill summary written from a markdown template. Its heading carries the case and the date, and it opens like this:

```markdown
# Cold-Call Prep — [case] — [date]

**Questions drilled:** [N]
**Strong:** [questions where they were confident + right]
**Shaky:** [questions where they guessed or hedged]
**Missed:** [questions where they didn't know]
```

After the count of questions drilled, the questions are sorted three ways. Strong means you were confident and right, Shaky means you guessed or hedged, and Missed means you didn't know.